**QuickBooks already gives totals in its summary objects. Can the cash-flow-snapshot skill just quote those?**

Not without checking first. The cash-flow-snapshot skill in Anthropic's Small Business plugin carries a blunt warning: "QuickBooks summary fields lie." It tells Claude to read `shared/quickbooks-report-traps.md` (written in the skill as `../../shared/quickbooks-report-traps.md`) before quoting any total from a QuickBooks summary object. Two cases are named. The accounts payable (AP) aging summary can show a negative overdue figure, and the profit and loss (P&L) summary can show zero expenses against real rows. The remedy the skill gives is to total the rows, or to use the detail call.